Alert volume down 11% overall and confirmed attacks detected per customer up 41%: a Claude customer case study reports both changes as following one step, the deployment of agentic analysis in which Claude investigates security signals autonomously. The company that saw these results is eSentire, the managed detection and response provider, and the investigations run on its Atlas platform.